**Questions and answers: reading events and runs in Managed Agents (beta, Anthropic TypeScript SDK)**

*What can I do with a session's events?*
`client.beta.sessions.events` has `list`, `send` and `stream`. You can read events with `list` or `stream` and write them with `send`. In all three cases the session ID is the first argument.

*Does a thread offer the same three methods?*
No. A thread is nested under a session and has events of its own, reached through `client.beta.sessions.threads.events`. That namespace contains `list` and `stream` but lacks `send`, so it only reads.

*What do the thread event methods take and return?*
Each leads with `threadID`. `list` calls GET /v1/sessions/{session_id}/threads/{thread_id}/events and returns `BetaManagedAgentsSessionEventsPageCursor`. `stream` returns `BetaManagedAgentsStreamSessionThreadEvents`.

*Where are deployment runs? I looked for `client.beta.deployments.runs`.*
A deployment run is the object produced when a deployment is run. Runs are not nested under deployments; they form a top-level beta resource, `client.beta.deploymentRuns`, and their paths begin with /v1/deployment_runs.

*Which methods does `deploymentRuns` have?*
It has two, and both are GET requests. `retrieve(deploymentRunID, { ...params })` calls /v1/deployment_runs/{deployment_run_id} and returns `BetaManagedAgentsDeploymentRun`. `list({ ...params })` calls /v1/deployment_runs and returns `BetaManagedAgentsDeploymentRunsPageCursor`.

*How do the three `list` calls compare?*
They differ in the leading argument. With `client` as an SDK client:

```ts
await client.beta.sessions.events.list(sessionID, { ...params });
await client.beta.sessions.threads.events.list(threadID, { ...params });
await client.beta.deploymentRuns.list({ ...params });
```

The runs list is the only one of the three that takes no positional ID.